**Q: We don't run our own containers; our driver talks to a hosted browser service. What changes for the Anthropic TypeScript SDK browser toolset?**

Two things change for `browser_toolset_20260801`. First, egress rules and browser isolation belong to the provider rather than to you. A request that your driver's interception misses can therefore reach whatever the provider's network can reach.

Second, a hosted browser cannot mount your upload roots, the directories that path uploads are allowed to come from. The shipped `BetaNodeFilePolicy` judges paths on the machine that runs the SDK, which is not where the hosted browser runs. Either refuse path uploads and have `file_upload` use `document_ids` (Files API documents), or check the paths where the browser runs.